**Handoff note for the engineer taking over our Claude API scheduling agent**

Start by watching the context window. Tool use fills it from two directions: the tool definitions sent with each request, and the `tool_result` blocks that accumulate in the history as tools return output. When an agent has many tools or runs for many turns, the window can fill up while the task is still unfinished.

Before changing anything, find out which of the two is consuming the tokens. Claude Platform has four approaches, two for each source:

- For tool definitions, use tool search, which loads definitions on demand, or prompt caching, which lowers what repeated definitions cost.
- For `tool_result` blocks, use programmatic tool calling, where one script replaces several roundtrips, or context editing, which removes old results from the history.

One member of that list behaves differently. Prompt caching changes the bill and leaves the token count in context as it was. The other three keep tokens out of the window or take them out of it. If the window is full, caching is not the fix.

Our agent has 50 tool schemas, and we do not load them upfront. The definitions are marked `defer_loading: true`, and the request includes a tool search tool. A deferred definition stays outside the context window until Claude asks for it.

You will find three approaches running at once, which is deliberate, since each handles a separate part of the problem. Tool search cuts the number of definitions loaded. Prompt caching spreads out the cost of the definitions that remain. Context editing trims stale results as a conversation lengthens.